Both access tokens and Developer API keys can be sent the same way in a direct HTTP request to Claude on the Claude API: as a bearer value, written `Bearer <token>`. Any such request that lacks the legacy `x-api-key` header must carry this value. A request holding an access token, for example, includes the line below.

```
Authorization: Bearer <token>
```

The header that takes the bearer value is named `Authorization`.